**Asking for music or captions in a QuickDesign Seedance video**

A user who wants a soundtrack or text burned into the frames has to ask for it explicitly. Phrases such as "with a beat", "cinematic score" and "müzikli" count as requests for music, while "with subtitles", "altyazılı" and "TikTok-style text overlay" count as requests for burned captions. These are the only situations in which Claude leaves the directive "No music score. No subtitles or on-screen text." out of a Seedance reference-to-video (R2V) prompt that would otherwise carry it, under the rules of the QuickDesign skill from the anthropics/claude-plugins-community repository.